**Q: I've heard Spotify's agents did better on more uniform code, even though the standardization was originally done for people. Correct?**

Correct on both counts, by the account of Niklas Gustavsson, Spotify's Chief Architect and VP of Engineering. He told Anthropic's Boris Cherny in an Office Hours interview that Spotify had been driving more consistent code bases and more alignment on the tools and frameworks it uses. That standardization was originally an investment to simplify things for humans and make them more productive, and it carried over really well to agents. His explanation was that Claude finds inspiration in other pieces of code in Spotify's repositories, and "if they look ten different ways, Claude is going to be more confused." Spotify had been seeing that the more consistency it had, the better its agents worked.